A customer who wants Anthropic to bill them for the Claude usage inside Niteshift's cloud agent platform can arrange it by linking their Claude Platform organization in Niteshift. The link is available if that organization is billed directly by Anthropic. This feature is called linked billing, and Niteshift supports it as a beta.